# Context and planning in an AI coding agent: Windsurf's Cascade

A coding agent has to decide what to do next, and that decision depends on what has already happened in the session. Anthropic's customer case study on Windsurf describes how one company approached the problem. Windsurf, which the case study calls a leading AI coding platform, uses Claude to power two things: an AI-native IDE (Integrated Development Environment) and Cascade, an AI agent that acts as an intelligent coding partner.

**Session history.** Windsurf selected Claude specifically because it could understand and reason about long sequences of development activity. The case study, which names no particular Claude model version, credits Claude's extensive context window with keeping Cascade aware of everything that has occurred in a development session. Cascade uses that history to make better decisions about its next action. Anshul Ramachandran of Windsurf described the role this way: "Claude powers some of the reasoning and planning parts of Cascade. When a developer is working, Claude looks at everything that's happened in their session and figures out the best next steps, maintaining that full context throughout the conversation."

**Codebase understanding.** A second ingredient comes from Windsurf itself. The company has a background in ML (machine learning) infrastructure, and over years of work with large enterprises it built systems that parse and understand complex codebases. According to the case study, these systems complement Claude's strengths and allow Cascade to work with production code. Ramachandran treats them as a precondition: "Success with AI in production environments starts with understanding complex codebases. Without that foundation, even the best AI models will fall short."

In the case study's account, then, Claude supplies some of Cascade's reasoning and planning, and Windsurf supplies the parsing of enterprise-scale code.